The `pattern` keyword applies a regex in a Claude structured outputs schema. It supports full matching (`^...$`) and partial matching. The available quantifiers are `*`, `+`, `?`, and simple `{n,m}` cases. Character classes `[]`, `.`, `\d`, `\w`, and `\s` work, as do groups written `(...)`. Some rules differ on Claude 5.5 and earlier models. The example uses full matching, two character classes, and a simple range quantifier:

```json
{ "type": "string", "pattern": "^[A-Z]+-\\d{2,4}$" }
```